Which policies an @Claude session receives is settled at session start, and the answer is all of those bound along its resolution chain. If one policy bundle is bound to the organization and another to a channel agent scope in that chain, both take effect together. The bundles are called identity profiles, and their additive application is described in the `config-guide` skill of the `claude-tag-troubleshoot` plugin, found in `anthropics/claude-tag-plugins` on GitHub.